**Review triage, dossiers, investigations and reports in Claude**

Sorting a review queue by risk is one job that can move from a dashboard into a conversation with Claude. Putting together due-diligence dossiers, looking into suspicious activity and drafting regulatory reports are three more. The claim comes from the Claude marketplace listing for Sumsub, which says that users who connect their Sumsub account can do these four things with no need to click through the Sumsub Dashboard.